# Design note: access and permissions when a team uses both Claude Code interfaces

**Context.** Some teammates use the Claude Code CLI and others use the Code tab of Claude Desktop. The goal is consistent behavior in both.

**Decision 1: keep shared behavior in files.** Local Desktop sessions read what the CLI reads. That covers project instructions in `CLAUDE.md` and `CLAUDE.local.md`, MCP servers in `.mcp.json` or `~/.claude.json`, hooks and skills defined in settings, and the settings in `~/.claude.json` and `~/.claude/settings.json`. Permission rules and allowed tools in `settings.json` reach Desktop sessions too. This matters because the app has no per-session equivalent of `--allowedTools` and `--disallowedTools`.

*Caveat:* some settings keys behave differently in the Code tab, so check any key the team depends on. The statement about shared files holds for local sessions.

**Decision 2: describe multi-directory work by session type.** The CLI uses `--add-dir`. In Desktop the step depends on the environment:

| Session type | Equivalent of `--add-dir` |
| - | - |
| Local | Add folders to the session |
| SSH | Add folders to the session |
| Cloud | Select several repositories |

**Decision 3: treat permission bypass as plan-dependent.** The flag `--dangerously-skip-permissions` corresponds to Bypass permissions mode in Desktop. Who controls it varies:

- **Pro, Max, and Ultra:** the user enables "Allow bypass permissions mode" under **Settings > Code** or **Settings > Claude Code**.
- **Team and Enterprise:** organization policy decides.

Onboarding instructions should therefore ask which plan a teammate is on before pointing to the Settings toggle.